**Asking for design quality in animations and visual documents**

Visual hierarchy, considered design and well-placed animation are things to request by name when prompting through the Claude API. Current models, including Claude 4.6 and later and Claude Haiku 4.5, follow such instructions closely and typically return something usable on the first try, whether the output is a presentation, an animation or another visual document. A product overview deck might be requested like this:

```text
Create a professional presentation on our product roadmap. Include thoughtful design elements,
visual hierarchy, and engaging animations where appropriate.
```

This wording follows Anthropic's recommended prompt for document creation.